CarGurus is a plugin listed in the Claude marketplace on claude.com under the tagline "Find, buy, and research cars." It lets a person find the right new or used car by describing, in plain language, what they are looking for. The listing carries an "Add to Claude" link for adding the plugin, and its address is claude.com/marketplace/plugins/cargurus.